Dolly's Claude-powered platform leaves full control with the teacher. Any content or feedback it produces can be edited by the teacher before it is shared with students, and teachers always have the final say. Owen Morgan, Dolly's CTO, summed up the platform's role in Anthropic's Dolly case study by saying that it acts as "an assistant, not a replacement."